Some teams want slow tools to finish in the background of a Claude conversation but would rather have Anthropic run the tool loop. The Messages API version of async tools does not fit that wish, since there your own application must drive the loop of tool calls and results. The option that hands the loop to Anthropic is async tools in Claude Managed Agents.